Kwame submits a pull request to his team's inventory service with inconsistent indentation and no new tests. Claude's comments on GitHub mention neither, flagging only an off-by-one error. He wonders whether something is misconfigured.

Nothing is broken. By default, Code Review for Claude Code focuses on correctness: bugs that would break production, not formatting preferences or missing test coverage. If Kwame's team wants more checked, they can expand the review by adding guidance files to the repository. One is a REVIEW.md file at the repository root, which Claude discovers automatically and which can hold rules such as "any new API route must have an integration test." These rules add to the default correctness checks. Code Review is available on Team and Enterprise plans, except for organizations with zero data retention enabled.